**Q: I figured `CLAUDE_CODE_EFFORT_LEVEL=ultracode` would enable ultracode in Claude Code without typing a command each time. Is that the right approach?**

No. That environment variable doesn't accept `ultracode` as a value, and neither does the persisted `effortLevel` setting. Ultracode, under which Claude orchestrates dynamic workflows for substantive tasks, is a Claude Code setting rather than a model effort level, and it has its own key:

```json
{
  "ultracode": true
}
```

You can set `"ultracode": true` in a settings file, pass it with the `--settings` flag, or send it in an Agent SDK control request. Ultracode remains unavailable if workflows are turned off or the model doesn't support `xhigh` effort.